A game studio drafts character dialogue with Claude through its Google Cloud project and already has a no-retention arrangement for that setup. The tools programmer wants to switch the dialogue generator to Claude Opus 5.6 and expects the arrangement to follow the model change.

On Claude Models on Google Cloud (Anthropic managed), a zero data retention (ZDR) arrangement may not extend to all models. Claude Opus 5.6 belongs to a group called Covered Models. These require data to be retained for 30 days, unless the organization qualifies to use them under ZDR.

The programmer should ask the studio's Anthropic account representative whether the organization qualifies. If the answer is no, two routes remain. Workloads that need ZDR can stay on a model that has no 30-day requirement, or the studio can look at the other ways Anthropic offers to use a Covered Model.